Whether a Claude model string needs a provider prefix depends on which AWS-related service receives it. IDs that begin with `anthropic.` are the format of Amazon Bedrock, the partner-operated service. An unprefixed ID such as `claude-opus-5-6` or `claude-sonnet-5-6` is the first-party format, and it is also the one taken by Claude Platform on AWS, the service that Anthropic operates.